**Does the 256 limit cap the gateway's memory use?**

*I left the concurrency limit at its default, so I assumed memory per replica is bounded and I can run small containers. Safe?*

That assumption doesn't hold. The limit of 256 restricts how many requests a Claude apps gateway replica sends upstream at once, not how many it holds. An open request takes up memory in the gateway process both while it streams and while it waits for a free slot. Waiting requests retain their request bodies, so an overloaded replica's memory keeps climbing even at the default.

Base the container's memory on how many requests are open at peak, and monitor it whenever you change the limit. Running out is disruptive: the replica is killed, and every stream it was holding is dropped.